A greenhouse-monitoring app handles duplicate-link failures nicely when the browser comes back with one. Then a grower approves successfully, the server trades in the code, and an unhandled exception appears.

Linked billing, in beta under Claude Platform OAuth, can deliver `user_profile_already_linked` in two places, and the app covered only one. If the person returns to the app, the redirect URI carries `error=user_profile_already_linked` along with the app's `state` value. The token endpoint returns the same error from the code exchange when the conflicting connection, the record tying an organization to a user profile, was made after the approval. The handler needs to run on both paths.

The redirect path has one more detail. When the cause is that the organization already has a connection, `auth.claude.com` has already asked the person to contact the developer with this error code, so support should recognize it.